**Walkthrough: the four exercises in Claude for Security Leaders, Level 2**

Anthropic's "Claude for Security Leaders, Level 2" workshop needs only a browser. Every exercise runs as a guided simulation of the Claude Security plugin (beta) on a practice app, so you install nothing. These are the exercises in the order Anthropic lists them.

1. **Make the threat model drive the scan.** Start from a threat model for the practice app. Correct what it gets wrong about trust, then watch a demo that shows what a rescan changes.

2. **Burn down a backlog.** Take a scanner backlog, meaning the findings that a scanner has reported, and check it against the code. Group repeated findings by root cause, use your threat model to rank what matters, and assign owners.

3. **Fix with proof.** Get a failing test and a drafted patch. A separate agent reviews the patch, and a person approves the pull request.

4. **Hunt the variants.** Variants are the other places where the same flaw lives. Turn a finding into a Semgrep rule, then see Claude search the whole app for those places and rank what it finds.

The threat model appears in two exercises: it drives the scan in the first and guides the ranking in the second. Ranking also appears twice, once for the backlog and once for the variants that Claude finds across the practice app.